A chief financial officer saw that many more staff were using AI tools than a couple of years earlier, and she wondered whether rising use meant the company was gaining anything durable. Anthropic raised the same doubt in "Building AI agents for the enterprise," dated April 30, 2026. The article cited the September 2025 Anthropic Economic Index, in which 40 percent of U.S. employees reported using AI at work, up from 20 percent in 2023. Anthropic called these gains significant but said a looming question remained: "will AI produce lasting advantages or incremental gains that plateau within a quarter?" The question separates adoption from advantage, which was the distinction the officer needed when reviewing her company's spending.